Every task that Olga sends to her agent begins with the same pasted paragraph about acting like an experienced engineer and respecting Python style rules. She teaches a coding bootcamp, has a dozen task strings, and is tired of keeping that paragraph in sync across them.

Standing instructions like these fit a custom system prompt. In the Claude Agent SDK, she sets it as a field on the options object: `system_prompt` in Python, or `systemPrompt` in TypeScript. The `prompt` passed to `query` can then describe only the job at hand.

```python
options = ClaudeAgentOptions(
    allowed_tools=["Read", "Glob"],
    permission_mode="acceptEdits",
    system_prompt="You are a senior Python developer. Always follow PEP 8 style guidelines.",
)
```

The other two fields pre-approve the `Read` and `Glob` tools and auto-approve file edits. Olga passes this object as the `options` argument of `query`.